Sign-in records in an Enterprise Admin Console deployment of Claude Desktop cover browser sessions, sign-in attempts, and the tokens that Anthropic issues to users' apps at sign-in. Anthropic stores these records, but for each session's secret and each token it keeps a hash instead of the value itself. A record can include details such as the person's email address, IP address, user agent, location down to the city, sign-in method, and the time.